`/tasks` opens the background tasks list in Claude Code, Anthropic's agentic coding tool for the terminal. Version 2.1.281 changed how the list handles one kind of entry. When the user presses `x` on a running `/ultrareview`, Claude Code now asks for confirmation first, and the review stops only after that question is answered.